For emission, the field name to use in Allotrope Simple Model (ASM) output is "detector wavelength setting", and "emission wavelength setting" counts as an error. Detection types take a capital letter, so "Absorbance" replaces "absorbance". The manifest goes in as a URL string rather than as an object. All three corrections appear among the common mistakes to avoid listed by instrument-data-to-allotrope, the lab data conversion skill in the bio-research plugin of Anthropic's knowledge-work-plugins GitHub repository.